Packaging a plugin straight from a repository for Claude for Government calls for some cleanup. Remove items like `.gitattributes` and `.github/` before zipping. Stray `.DS_Store` files, `.gitignore` and Apple's `__MACOSX/` folders can stay, since they are discarded automatically. Check also that every file and folder name is ASCII. The two dot-prefixed names that a package is permitted to hold are `.claude-plugin/` and, at the root, `.mcp.json`.